Seven steps take a user from an open ERP invoice or bill to a matched blockchain transaction in the TRES ledger. The ERP is verified, the input is identified, suggestions are fetched, the user picks one, the payment account and fiat are configured, the change is confirmed and applied, and the flow loops. Starting from an invoice/bill ID instead of a transaction hash does not alter the flow. This is the structure of tres-invoice-bill-matching, the TRES Finance plugin skill for Claude Code, which also asks Claude for terse replies with numbered options.